**Q: My prompt template ends with "write out your reasoning, then answer." Fine to keep on Claude Haiku 5.5? And can this model turn a request down?**

Delete that line. Prompts for Claude Haiku 5.5 should drop any instruction that asks the model to write its reasoning.

As for the second part, yes. Safety classifiers can decline a request on Claude Haiku 5.5, which is new compared with Claude Haiku 4.5. A declined request comes back from the Claude API with this value:

```
stop_reason: "refusal"
```

Server-side fallback isn't available for Claude Haiku 5.5, so your client code has to check for that stop reason and decide what happens next, for example by showing the user a message.